**The request in the Python quiet-agent reminder example**

`client.beta.messages.create` is the call that Anthropic's Python example makes at each step of an agent loop that reminds a silent Claude agent to report its progress. The request names two betas and also passes the model, the token limit, the tools, the conversation and the thinking setting:

```python
response = client.beta.messages.create(
    model="claude-opus-5-6",
    max_tokens=16000,
    betas=[
        "thinking-display-updates-2026-08-18",
        "mid-conversation-system-clear-at-2026-08-21",
    ],
    tools=tools,
    messages=messages,
    thinking={"type": "adaptive", "display": "updates"},
)
```